**Does the assistant act as whoever asked?**

Kwame administers Slack for a logistics firm. A new coordinator and a ten-year manager both ask Claude questions in the `#dispatch` channel, and Kwame wants to know whether Claude borrows each asker's logins.

In Claude Tag, Anthropic's Claude for Slack, the answer is a concept called agent identity. In channels, Claude acts under its own service accounts, which an admin provisions, and not as the person who asked. Claude Tag connectors authenticate the agent itself, not any person.

What Claude can reach is set per channel, so the coordinator and the manager work with the same access in `#dispatch`. Kwame's job is to decide what that channel should reach and provision it. There is one addition: Claude can use someone's personal connectors in a channel for that person's own tasks, after that person allows it.